An enterprise that wants to ask about running Claude in its own data center should contact its Anthropic account team. Location matters for the answer, because Anthropic's Dec 2, 2026 announcement makes the on-premises option available in approved geographies. The option in question, where AWS builds and operates a dedicated deployment at the customer's site, is Claude via AWS AI Factories.